The operator service account is the credential to use in Claude Platform Linked billing (beta) when all requests that bill customers originate in your own back end. In that setup you bill each customer while authenticated as the operator service account, and the separate OAuth access token that comes with each linked customer isn't needed. Those per-customer tokens serve a different case: code outside your full control that calls Claude for one customer.